Rising precision paired with falling recall in a code-review eval can trace back to the wording of the prompt. The model may still be locating the bugs but declining to report those it judges under the threshold it was given, with lower-severity ones dropping out most. Claude Opus 4.8 might behave this way when told "don't nitpick," "be conservative," or "only report high-severity issues," since it might honor such lines more faithfully than earlier models did. Its investigation stays equally deep, and fewer investigations turn into reported findings.